"Claude Code for Semiconductor Teams," an on-demand Anthropic webinar, comes with a description that makes a claim about engineering practice. According to Anthropic, leading hardware and software engineering teams are moving beyond autocomplete to build AI-native semiconductor workflows. Anthropic attributes two effects to those workflows: they compress SDLC (software development life cycle) timelines, and they accelerate manufacturing R&D (research and development). The webinar invites semiconductor engineers and leadership to learn how these teams are doing this.